**Finding out whose usage has no tag value**

An eligible Claude Enterprise organization using chat and session tags (beta) may want to know who has usage that carries no cost code across projects, chats and sessions. The Usage and Cost Analytics API answers this with two changes to a report by tag. The grouping becomes `actor` instead of the tag, and an empty-valued `claude_apps` filter is added. Substitute your own key for `cost_code` in its URL form:

```
tags[claude_apps][cost_code][]=
```